**Letting Claude Tag write to an API host as well as read from it**

Updating or removing records on a service with `PUT`, `PATCH` or `DELETE`, or creating them with `POST`, takes an explicit choice in the Bundle's allow entry, the domain entry that lets matching requests through. Left to its defaults in the Claude Tag API (beta, for Claude Enterprise organizations), such an entry covers just `GET`, `HEAD` and `OPTIONS` on port `443`, across all paths. The field that widens it is `methods`, given either `null` for every method or a list:

```json
{"match": {"hosts": ["tickets.example.com"], "methods": ["GET", "PUT", "PATCH"]}, "action": {"type": "allow"}}
```